**What actually makes a schema expensive for Claude to compile?**

*Compiler person here. I'd like to know where the cost comes from before refactoring our Claude Opus 4.6 schemas.*

For structured outputs on Claude 5.5 and earlier models, Opus 4.6 included, the API compiles each schema into a grammar, and two schema features stand out for their cost.

Union types are especially expensive. A parameter that uses `anyOf` or a type array such as `"type": ["string", "null"]` creates exponential compilation cost, and a request can have at most 16 of them.

Optional parameters, meaning those left out of `required`, are the second source. Each roughly doubles a portion of the grammar's state space, and the cap is 24.

Both caps are totals across all strict schemas in one request.